**`/v1/skills/{skill_id}/versions/{version}` in the Claude Skills API**

The path `/v1/skills/{skill_id}/versions/{version}` points to exactly one version of one skill in the Claude Skills API. Two methods apply to it: `GET` is GetVersion and retrieves that version, and `DELETE` is DeleteVersion and deletes it. Since the Skills API is out of beta, requests go without a beta header.

```http
GET    /v1/skills/{skill_id}/versions/{version}   GetVersion
DELETE /v1/skills/{skill_id}/versions/{version}   DeleteVersion
```